**If a cron-fired agent hits an MCP tool that needs approval at 4 AM, won't it just time out and carry on?**

No, the run waits indefinitely. When a Claude Managed Agents scheduled deployment (beta) fires, no client is attached to answer the prompt. A tool call pauses for approval under `always_ask`, which is the MCP default, or under `auto` when no determination is reached. Answer those calls from a `session.status_idled` webhook handler.

One caveat applies when the deployment sets `async_tools` to `{"type": "enabled"}`. With async tools, that webhook might not fire for a call awaiting approval, so you must also list the events of sessions in the `running` state to find and answer such calls.